**Q: We've been running agents for a while and are eyeing self-healing setups. If the system repairs itself, we can stop worrying about rollback, can't we?**

A: You can't. Anthropic's "Zero Trust for AI agents" guide cautions that the fundamentals still matter: "If you cannot reliably roll back to a known-good state, no amount of automation will save you." Self-healing systems with automatic remediation are the recovery capability of the guide's Advanced tier, its highest. Agents are deployed with automatic restart on failure, circuit breakers isolate failing components, and replacement agents are provisioned automatically when recovery fails. The guide says this removes the need for intervention entirely, but reliable rollback remains necessary underneath it.